**What was fully released and what was still early**

A county's digital services director is drafting a planning memo. His developers have asked for an AI coding tool, and his office staff want an assistant that goes with their Microsoft software. Before he promises anything, he has to sort out which of Anthropic's public sector offerings had reached full release and which had not.

Anthropic's article of September 30, 2026, titled "Claude for Government is now generally available," gives him the split. It announced that Claude for Government was generally available. The same article said that Claude Code CLI and Claude for Microsoft 365 were also available, in early access.

His memo can therefore list two statuses as of that date. Claude for Government goes under general availability, while Claude Code CLI, for the developers, and Claude for Microsoft 365, for the office staff, both go under early access.